**Proxy settings and tool policies don't carry over to Claude Duet for Mac**

Proxy settings that an admin configured for Claude Desktop aren't read by Claude Duet for Mac, and tool policies set for Claude Desktop aren't followed by Claude Duet's computer use (beta) or folders features. What does carry over is narrower: the limits on computer use, on folders, and on organizations. Those limits come from Claude Desktop's configuration profile, and Claude Duet ignores the other keys there. This is relevant to Team organizations and to Enterprise organizations in the app's private beta.